**Giving a Claude Tag credential a new name from the command line**

Suppose a Claude Tag Bundle holds a secret for a billing service and you want it labeled "Internal billing API". A curl command with four headers and a one-field JSON body makes that change:

```bash
curl https://api.anthropic.com/v1/organizations/claude_tag/bundles/$BUNDLE_ID/credentials/$CREDENTIAL_ID -H 'Content-Type: application/json' -H 'anthropic-version: 2026-10-21' -H 'anthropic-beta: experimental-claude-tag-2026-10-21' -H "Authorization: Bearer $ANTHROPIC_API_KEY" -d '{"display_name": "Internal billing API"}'
```

The URL targets the beta Claude API endpoint called Update Bundle Credential. The credential keeps its identifier after the rename, and one marked `read_only` true is edited in claude.ai.